An exchange about a file can finish without any modification at all, so an application should not assume that an edit command will always arrive. What comes at the close is a complete explanation, in which a supported model such as claude-mythos-5-2 describes its findings and the changes it made. This explanation is the final step of working with the text editor tool, the Claude API tool for viewing, creating and editing text files.